The header value `compact-2026-09-04` applies to one of the Claude API's two kinds of compaction: compaction on demand, where the application requests a summary of older turns. It accompanies the top-level `compaction` parameter. Compaction at a token threshold, where the API summarizes once input tokens reach a trigger, has a beta header of its own, so the on-demand value shouldn't be assumed to cover it.